A Claude email domain change under Google Workspace SSO, done without directory sync (SCIM), starts small. Two or three test users get their new primary email, sign in through SSO, and check that their chats are still present. One gap remains before the rest of the organization is moved: a person who logs in by some other method with the new address would get a new, empty Claude account. Enabling Require SSO on both domains closes it.